An aborted update at a solar installer seemed harmless: the new containers failed their check, the developer removed them, and field crews kept getting job details from Claude through the old ones. She plans to look at the broken file in `config/` next week.

Waiting is the risk. The no-gap change for an MCP tunnel in Claude Enterprise starts a second Docker Compose project from the same directory as the first. Both projects read the same files, so the first project loads the faulty edit when it restarts, even though the second project is gone.

After a failed check on the new proxy, the new tunnel client or the tool-call test, do two things. Remove the new project, whose name is in the `NEW` variable:

```bash
docker compose -p "${NEW:?}" down
```

Then undo the edit or correct it immediately, rather than leaving it for the next attempt.